**`/run` and `/verify` in Claude Code**

`/run` and `/verify` are bundled skills, included with Claude Code, that work against your running app instead of tests alone. `/run` launches and drives the app so you can see a change working. `/verify` builds and runs the app to confirm that a code change does what it should, without falling back to tests or type checks.